While editing a Dockerfile, Tomás searches the options of `claude mcp add` for a way to make sessions hold off until his team's HTTP tool server has connected. He builds the runner image for a Claude Code self-hosted environment (public beta, Team and Enterprise plans), where the runner is the process that executes cloud sessions on company machines.

The key he wants is `alwaysLoad`, which makes session startup wait up to 5 seconds by default for that HTTP or SSE MCP (Model Context Protocol) server. `claude mcp add` offers no flag for it. `claude mcp add-json` accepts the key inside the server's JSON and writes it to `.claude.json`:

```dockerfile
RUN claude mcp add-json core '{"type":"http","url":"https://mcp.example.com/mcp","alwaysLoad":true}' --scope user
```

`--scope user` is required, because the runner doesn't seed the default local scope into sessions.